**What a gateway learns when Claude Tag calls from a Slack channel**

Suppose Claude Tag, acting in a single Slack channel, calls a gateway registered as `https://gateway.example.com` under Federated agent access. The gateway can read who issued the credential (`iss`, `https://identity.anthropic.com/agents`), who is calling (`sub`, `tenant`, `agent_id`), the destination (`aud`, the one-element array `["https://gateway.example.com"]`), timing (`iat`, `nbf`, `exp`), a unique ID (`jti`), the connection's bundle (`profile_id`, beginning `capp_`) and the Slack origin (`platform` set to `"slack"`, `slack_workspace_id`, `slack_channel_id`). The Slack claims can be absent, for example in a channel shared with another Enterprise Grid workspace. Extra opaque claims may appear too. Together these form the identity token's decoded payload.